**Our Claude Enterprise primary owner is away this week. Can an organization owner create the Enterprise Admin API key we need in claude.ai?**

That depends on the scopes. Two roles can create an Enterprise Admin API key in a Claude Enterprise organization, primary owner and organization owner, but they don't get the same choices:

- **Primary owner:** any scope.
- **Organization owner:** Compliance API scopes only, and only on a key for their own organization.

If your program needs something like `read:members` or `read:analytics`, the organization owner can't select it, and you have to wait for the primary owner. Making a narrower key now and widening it later doesn't work, because a scope can't be added to an existing key.